An agency builds marketing chatbots and creates a separate Claude workspace for each project from a provisioning script. After each run, someone still opens the Claude Console to click through the choices about where models may run. The developer wants the script to handle that step.

The Admin API can set both workspace inference geo settings. `allowed_inference_geos` lists the geographies where the workspace may run inference, and `default_inference_geo` is the fallback when a request omits `inference_geo`. Both fields go inside the `data_residency` object of a Create Workspace or Update Workspace request.

For new projects, the script includes `data_residency` in Create Workspace. For existing ones it uses Update Workspace, where a field that is left out keeps its value. To change only the fallback, the script sends `default_inference_geo` alone inside `data_residency`, and the allowed list stays as it was. The new default must be one of the allowed geos.